**The fake deploy finished before the draft**

You asked for a release note while a deploy was running, yet the deploy completed before any draft was written. This can happen in the Python async tools tutorial for Claude Managed Agents (beta header `managed-agents-2026-04-01`), because its simulated deploy lasts only 2 seconds. Stretch the wait to 60 seconds and start the program again, using a fresh session instead of the earlier one. The edit belongs in the stand-in function `run_deploy`, where `time.sleep(2)` becomes `time.sleep(60)`.